Priya maintains an internal inventory of everything her team provisions. For each Anthropic workspace that Terraform creates, she wants to record its identifier, when it was made, and whether it has been retired.

The `anthropic_beta_workspace` resource in the Anthropic Terraform provider (`anthropics/anthropic`, in public beta) exposes four read-only String attributes. `id` is the ID of the Workspace. `created_at` is an RFC 3339 datetime string for when the Workspace was created. `archived_at` is an RFC 3339 datetime string for when it was archived, and it is `null` if the Workspace is not archived. `compartment_id` identifies the Workspace's encryption compartment. Because these are read-only, Priya does not set them; she references them:

```terraform
output "workspace_created_at" {
  value = anthropic_beta_workspace.example_beta_workspace.created_at
}

output "workspace_archived_at" {
  value = anthropic_beta_workspace.example_beta_workspace.archived_at
}
```